Names in the Zoom SDK and API are not guaranteed to stay the same from one version to the next. For that reason, anyone preparing to release a Meeting SDK integration on Linux should first validate the current names against the documentation or the raw docs. The caution that names can drift by version appears in the "Meeting SDK Linux 5-Minute Preflight Runbook", which ships with the Zoom plugin in Anthropic's knowledge-work-plugins GitHub repository.